A hotel group's monthly summary requested cloud sessions for twelve property projects in one call. It ran for months, then began failing as usage grew, with no change to the code.

The Compliance API caps listing by project. When the projects named in `project_ids[]` on `GET /v1/compliance/apps/sessions/remote` together hold more than 5,000 sessions, the response is a 400 `invalid_request_error`:

```text
The projects in project_ids[] have too many sessions to list by project. Send fewer projects, or list without project_ids[]: each session names its project in claude_project_id.
```

Two fixes exist. The developer can split the twelve projects over several requests, so that each request's projects stay within 5,000 sessions combined. The alternative is to drop the filter and match on each session's `claude_project_id`, knowing that the unfiltered list leaves out some sessions. When a request names just one project, the message's second sentence starts with `List without project_ids[]`.